`"type": "array"` with `key` and `value` items is how Claude structured outputs handle data whose keys are not known in advance. Each item is an object that requires both properties and forbids extras:

```json
{
  "type": "array",
  "items": {
    "type": "object",
    "properties": {
      "key": { "type": "string" },
      "value": { "type": "string" }
    },
    "required": ["key", "value"],
    "additionalProperties": false
  }
}
```

It takes the place of a map, which cannot work because Claude returns only the object keys a schema lists.